Whenever Claude Code edits a database schema file in her project, Amara finds herself typing the same reminder about regenerating the client code. She'd like that reminder to arrive on its own, right when the edit lands.

She can automate it with a `PostToolUse` hook, a handler that Claude Code runs after a tool completes. The hook returns `additionalContext`, a string that is added to Claude's context alongside the tool result:

```json
{
  "hookSpecificOutput": {
    "hookEventName": "PostToolUse",
    "additionalContext": "The schema changed. Regenerate the client code before running tests."
  }
}
```

Her script can read `tool_input` from the hook's input to see which file was touched, then return the reminder only for the schema file. The field adds text for Claude; swapping out the result itself is the job of `updatedToolOutput`.